**Briefing for a team lead: what message threads buy and where they run**

Your team may propose message threads for an agent built on the Claude Messages API. The feature keeps the conversation on the server for a short time so that each later request carries only new messages.

**The gain.** An unthreaded agent uploads its whole history on every turn, and the API validates and tokenizes all of it each time. A thread limits most of that work to the newest turn. Expect smaller requests and a time to first token that stays lower and steadier as the history lengthens. The benefit is greatest in long agent loops.

**The status.** This is a beta. Developers opt in with the `thread` parameter and the beta header `message-threads-2026-08-12`. Four platforms offer it, all in beta: Microsoft Foundry, Claude Models on Google Cloud (Anthropic managed), Claude Platform on AWS and the Claude API.

**The models.** Twenty are supported: `claude-opus-5-6`, `claude-opus-5-5`, `claude-opus-5`, `claude-opus-4-8`, `claude-opus-4-7`, `claude-opus-4-6`, `claude-opus-4-5-20251101`, `claude-sonnet-5-6`, `claude-sonnet-5-5`, `claude-sonnet-5`, `claude-sonnet-4-6`, `claude-haiku-5-5`, `claude-haiku-4-5-20251001`, `claude-fable-5-2`, `claude-fable-5-1`, `claude-fable-5`, `claude-mythos-5-2`, `claude-mythos-5-1`, `claude-mythos-5` and `claude-mythos-preview`. Check the exact model ID that your agent uses against this list.

**The name.** Ask which "thread" a proposal means. Claude Managed Agents has session threads, and those are a separate feature. A message thread belongs to the Messages API and is requested through the `thread` field of a Messages request.